# Handoff memo: brand assets and approvals for our Linked billing app

**To:** Design and product marketing
**From:** Platform engineering

We are registering our product, Harbor Notes, as an OAuth app in the Claude Console so that customers can pay for their Claude usage through their own Claude organization. The feature is Linked billing, which is in beta on the Claude API. We need four things from you.

1. **A name.** Customers read it when they approve, so it should open with our product name. "Harbor Notes for Claude" follows the same pattern as "Example Analytics for Claude". "Claude Harbor Notes" is ruled out, because a name can't begin with "Claude", "Anthropic", or a look-alike of either. The word "official" also can't sit next to either name.

2. **A logo.** Send a square PNG or JPEG with sides between 256 and 2,048 pixels, no larger than 2 MB. Please send the final file, since a logo saves the moment it is uploaded. If we have none, customers see the app's initials.

3. **A homepage address.** We type it on the app's **Appearance** tab and confirm with **Save changes**.

4. **Names for a trial.** A new app begins in testing. Until we publish it and it is live, linking is limited to people on its **Test users** list, so tell us who should try it.

For awareness, engineering will select **Bill and link to organizations** under **What the app can do**. That choice grants the `billing:attribution` scope, the permission that lets the app bill customers. During creation, the person at the keyboard also accepts the Linked Billing Beta Terms on behalf of our organization, so anyone who wants to read those terms should do so beforehand.